Engineer-to-engineer sharing is how an AI coding tool spread through Ramp, the financial operations company. Individuals tried it independently, found the experience transformative and felt compelled to pass it on to colleagues, in the account of Ramp Senior Software Engineer Austin Ray. Anthropic's customer story calls the result a grassroots movement that grew out of personal experimentation with Claude Code.